**We pre-resize everything, yet click positions started drifting after we swapped Claude models. Nothing errored. How do we catch this next time?**

Pre-resizing holds up only as long as your pipeline outputs sizes that fit the model you call. Moving to a model on a different resolution tier, or adding a new image source, can bring server-side resizing back with no warning, and Claude's coordinates then refer to an image smaller than yours.

To make the problem visible, add the optional `transformations` field to the image content block in your Messages request:

```json
{
  "type": "image",
  "source": { "type": "base64", "media_type": "image/png", "data": "..." },
  "transformations": { "oversized_image": "error" }
}
```

A request in which that image would have been resized now gets rejected, so the mismatch surfaces as a failure rather than as shifted coordinates.